**Listing one part of a memory store**

When only the memories under `/notes/` are wanted rather than everything in a memory store, the listing can be filtered by the start of each memory's path. A request with no such filter returns the whole store. Secrets and personally identifiable information have to stay out of the filter text, since it travels as part of the request URL. In the Claude API's beta List Memories endpoint (`GET /v1/memory_stores/{memory_store_id}/memories`), this filter is the `path_prefix` query parameter.